**Converting a click-by-click runbook into Python. It says to press Add key, then Verify, in the Claude Console. Which SDK methods replace those buttons?**

For a customer-managed encryption key (CMEK) on Claude Platform, each button has an Admin API counterpart. **Add key** does what `client.organization.external_keys.create(...)` does: it creates the external key, which refers to a key you already made in AWS KMS, Google Cloud KMS, or Azure Key Vault. **Verify** does what `client.organization.external_keys.validate("ekey_<id>")` does, where `ekey_<id>` is the `id` returned by the create call. The Python version needs an access token with the `org:admin` scope in `ANTHROPIC_AUTH_TOKEN`, with `ANTHROPIC_API_KEY` unset.